**Q: I'd like to build my own automation around Claude Code in GitHub Actions, something beyond the ready-made @claude bot. Is there a lower-level building block for that?**

Yes, the Claude Code Base Action. It is a GitHub Action, referenced as `anthropics/claude-code-base-action`, that runs Claude Code inside your GitHub Actions workflows. Its purpose is to let you build any custom workflow on top of Claude Code: you add it as a step and supply the inputs. Its documentation lives in `base-action/README.md` of the anthropics/claude-code-action repository. Keep in mind that it is a thin wrapper that enforces no trust boundaries on its own, so you are responsible for making sure the prompt and working directory are trusted.